The cache read price in Claude prompt caching is the rate charged when a request reuses a stored prefix. It varies by model and never exceeds a tenth of the input price. Claude Haiku 5.5 charges the standard 0.1x. Claude Opus 5.5 and Claude Sonnet 5.5 charge 0.05x. Claude Fable 5.1 and Claude Fable 5.2 charge 0.025x. No single multiplier applies to all Claude models.